**`PreModelSwitch hook <name> did not respond before its timeout` (Claude Code)**

The reason `PreModelSwitch hook <name> did not respond before its timeout` appears after the colon in Claude Code's message about a blocked model switch. A PreModelSwitch hook approves or refuses a requested change of model, and one that gives no answer before its timeout blocks the switch. The session keeps running on its current model. Fix the command that hangs, or raise that hook's `timeout`, and then switch again.